One exception exists on the retention side and none on the HIPAA side. That asymmetry summarizes how data is handled for agents on Claude Platform, including those configured visually in the Claude Console. Self-hosted Managed Agents under Legacy ZDR is the only case in which zero data retention (ZDR) eligibility holds, while HIPAA ineligibility reaches every sub-feature. Both rules belong to Claude Managed Agents, which is in beta on the Claude API and Claude Platform on AWS.